**Practice problems with solutions: Claude Managed Agents in the Java SDK**

An agent in Claude Managed Agents stores a model, a system prompt and tools. A session runs from an agent that already exists. Assume `client`, `agent` and `environment` are defined.

**Problem 1.** A manager asks for "an assistant that can help with whatever comes up." Should `web_fetch` or `web_search` be enabled?

*Solution.* Neither. The request is open-ended, and such work keeps both web tools disabled. Setting `enabled` to true is reserved for a job whose description requires the web. Tell the manager how to switch the tools on.

**Problem 2.** Build the agent toolset for that assistant, using the `auto` permission policy.

*Solution.* This requires Java SDK 2.63.0 or later:

```java
BetaManagedAgentsAgentToolset20260401Params.builder()
    .defaultConfig(BetaManagedAgentsAgentToolsetDefaultConfigParams.builder()
        .permissionPolicy(BetaManagedAgentsAutoPolicy.builder().build())
        .build())
    .addConfig(BetaManagedAgentsWebFetchToolConfigParams.builder().enabled(false).build())
    .addConfig(BetaManagedAgentsWebSearchToolConfigParams.builder().enabled(false).build())
    .build()
```

Because `auto` can hold a tool call for approval, the code streaming session events must reply. It sends `deny` when nobody is watching and never sends `allow` to all paused calls.

**Problem 3.** Start a session on that agent's ID and version, with async tools on and the title "Quickstart session", then read the new session's ID.

*Solution.*

```java
var session = client.beta().sessions().create(SessionCreateParams.builder()
    .agent(BetaManagedAgentsAgentParams.builder()
        .id(agent.id())
        .version(agent.version())
        .build())
    .environmentId(environment.id())
    .asyncTools(BetaManagedAgentsSessionAsyncToolsEnabledParams.builder().build())
    .title("Quickstart session")
    .build());
System.out.println(session.id());
```

The builder receives the agent reference, the environment ID, the async tools setting and the title, and `session.id()` on the result gives the identifier.